The Commercial Legal plugin is optional for triaging non-disclosure agreements (NDAs) in Claude Cowork. It supplies /review and other commercial-contracting skills as a starting point, but the workflow doesn't depend on it. If your admin manages plugins and Commercial Legal isn't available yet, skip the plugin step. The triage prompt, which asks Claude to check an NDA against each criterion in your playbook and either clear it for signature or list the exceptions, works without the plugin.